**Channel Service Layer (Zoom plugin, Contact Center architecture)**

The Channel Service Layer is the third of four layers in the Zoom Contact Center architecture defined by the partner-built Zoom plugin, which is published in Anthropic's knowledge-work-plugins GitHub repository. It consists of four channels: Chat, Video, ZVA, and Scheduled Callback. In the plugin's ordering it follows the Integration Surface and the Engagement State Layer and precedes the Persistence Layer.